**Can I recover a token from the compliance activity feed?**

*Q: I'm new here and lost the bearer token someone put into a Claude Code agent proxy credential. The audit event for it must include the value, right? Also, what exactly is one of these credentials?*

The value isn't there. Audit events in the Compliance API activity feed (`GET /v1/compliance/activities`) carry only credential names and settings, never the secret material itself.

As for what it is: a Claude Code agent proxy credential holds the secrets that the agent proxy injects into requests Claude Code sessions send to approved external services. Each credential belongs to an agent proxy profile. An event such as `ccr_agent_proxy_credential_created` tells you the credential's display name, type and profile, but it won't reveal the token.